A university IT administrator named Hana has learned that her Admin API key will not let her read a trusted identity provider's record in the Claude API. She knows she needs a different kind of credential but not where it comes from.

The endpoint she wants is Get Federation Issuer, `GET /v1/organizations/federation_issuers/{federation_issuer_id}`, which retrieves a federation issuer, meaning a registered external OIDC identity provider. It requires an OAuth access token with the `org:admin` scope, and there are two ways to obtain one. The first is a login command:

```bash
ant auth login --scope org:admin
```

The second is a workload identity federation rule. Either kind of token meets the requirement, provided it has the `org:admin` scope. Hana runs the command, then passes the resulting token in the `Authorization: Bearer` header of her request.